Task budgets are a beta feature to try for agentic work on Claude Opus 5.6. The migration checklist for Messages API code suggests them to developers coming from Claude Opus 4.8, Claude Opus 4.7, Claude Opus 4.6, Claude Opus 4.5 or Claude Opus 4.1. The item is phrased as something to try, and it isn't listed for other starting models.